Reconnecting after a network drop, or resuming after a crash, requires knowing which tool calls were approved, answered or left open. A Claude Managed Agents (beta) session holds that information in its own events, and a TypeScript client can derive every call's state from them. The reference custom tool loop is built on this approach, which is why it survives both situations. Recovery has a cost for tool authors: work that was cut off mid-run by a process death starts over, so executing a tool twice has to be safe.